# Common beliefs about eval scores, corrected

Four assumptions tend to surface while tuning a Claude-powered app against a fixed eval with `/claude-api hillclimb`. Here, "train" means the cases an analyzer reads while proposing changes, and "test" means the cases that measure the result.

**"Train improved, so the change is worth keeping."**
A train gain that test does not share indicates overfitting to the cases the analyzer saw. Revert the change and try another angle in the following round.

**"A huge jump is good news."**
With a model-as-judge grader, a jump beyond what the change could plausibly cause is suspect first. The edit may have introduced a surface pattern that the judge rewards, and from the score alone that cannot be told apart from real progress. Hand-check a few outputs and show them to the user.

**"The score went up a little each round, so we are still climbing."**
Point estimates drift. When several rounds in a row have overlapping intervals, the score has stayed within noise and the loop has probably reached a plateau. The next step is to sort the remaining failures by root cause, since they increasingly stem from the grader, the harness, the artifact's structure or plain variance, and more content edits cannot move those.

**"The budget is spent, so the loop ends here."**
The budget works as a guide. If it is running low while the score is still climbing or an obvious idea remains untried, the right move is to say so and propose extending. Each round closes by checking the planned stopping condition, waits if a requested check-in is due, and otherwise loops again.